**Why one member has Claude Code and another doesn't**

Two people in the same Claude Enterprise organization can end up with different access after a surface (a place to use Claude, such as Claude Code) is turned on. The first has it with no further step, while the second has nothing until an administrator grants it. Role type explains the difference. The person with automatic access holds a built-in role, which includes everything that is on for the organization. The person who waits for a grant holds a Custom role, which carries only the surfaces granted to it.